A developer on a fitness-tracking app declared two numeric fields in a JSON Schema for a function that totals workout minutes. He assumed the declaration would reject a wrong value before his code ran, so he wrote no checks of his own.

His function is defined with `betaTool()`, the JSON Schema helper from `@anthropic-ai/sdk/helpers/beta/json-schema` in the Anthropic TypeScript SDK. It serves the beta tool runner, which executes tools when Claude calls them. With `betaTool()`, the input Claude generates receives no runtime validation. If validation is needed, it goes inside the tool's `run` function:

```typescript
run: async (input) => {
  if (typeof input.a !== "number" || typeof input.b !== "number") {
    return "Both a and b must be numbers.";
  }
  return String(input.a + input.b);
}
```

His other option is `betaZodTool()`, the recommended helper, which provides Zod validation and requires Zod 3.25.0 or higher.